"Which part of Claude Platform do I start with?" asks an engineer at a museum. The project is an agent that researches the history of objects in the collection, working through catalog records and deciding its own next steps. She assumed that she would begin with raw calls to the Messages API, because her earlier projects did.

For building an agent on Claude Platform, the default surface is Claude Managed Agents, so that is where her design starts. She still has one thing to confirm first: Managed Agents is not available on every platform, and she needs to check that the platform through which the museum uses Claude offers it.

Two further facts belong in her plan. Managed Agents is in beta, and the catalog files that the agent works with must be uploaded, or mounted from a GitHub repository.